Kenji heads a support team and has one afternoon a month for the help center. He needs to decide what to write next and which existing pages deserve attention.

Two of the writing best practices in the `/kb-article` skill guide that choice. The skill drafts knowledge base (KB) articles and belongs to the customer-support plugin in Anthropic's knowledge-work-plugins repository. The first practice is to track what is missing, because "every ticket that could have been a KB article is a content gap." The second is to measure impact: articles that don't get traffic or don't reduce tickets need to be improved or retired.

In practice, Kenji would note each ticket that an article could have answered and treat that list as topics to write. He would then check traffic and ticket volume for existing articles, improving or retiring the ones that fall short.